**`CLAUDE_CODE_WEB_SEARCH_REFILLS_PER_HOUR`**

`CLAUDE_CODE_WEB_SEARCH_REFILLS_PER_HOUR` sets the rate at which the WebSearch budget of an interactive Claude Code session refills, and a value of 0 turns the refill off. It belongs to a change in Claude Code 2.1.290 (October 5, 2026), which made that budget refill over time at 100 calls per hour. Before that release, the budget ended after 200 calls.

```bash
export CLAUDE_CODE_WEB_SEARCH_REFILLS_PER_HOUR=50
```